`"enabled": false` on write or destructive tools in an `mcp_toolset`'s `configs` object is the denylist pattern of the MCP connector, a beta feature of the Claude Messages API. It is recommended in two cases: when building a read-only assistant, and when a human confirmation step should come before state changes. This toolset disables two such tools on a Model Context Protocol (MCP) calendar server and leaves the rest enabled:

```json
{
  "type": "mcp_toolset",
  "mcp_server_name": "google-calendar-mcp",
  "configs": {
    "delete_all_events": {"enabled": false},
    "share_calendar_publicly": {"enabled": false}
  }
}
```